A login screen appears and sign-in never finishes; a widget renders but calls can be neither placed nor received; `zp-make-call` and search-and-match act inconsistently. These three symptoms are the common complaints about Zoom Phone Smart Embed as recorded in "Forum-Derived Top Questions (Phone)". That checklist of Developer Forum questions is part of the Zoom plugin, a partner-built Claude plugin in the anthropics/knowledge-work-plugins repository on GitHub.